**`CompactBeforeNextTurn()`: no summary or a failed request**

`CompactBeforeNextTurn()` asks the Anthropic Go SDK's tool runner to replace its message history with a summary after the current turn (beta `compact-2026-09-04`). Two outcomes leave the compaction undone. If the API returns no summary, the runner prints a warning to stderr and keeps the history as it is. If the compaction request itself fails, the error is returned and the runner does not retry. A program that carries on after such an error must call `CompactBeforeNextTurn()` again to get a compaction.